**`evaluated_at` and `organization_id`**

These are two top-level string fields in the response of `GET /v1/compliance/organizations/{organization_id}/security_posture`, part of Claude's Compliance API. `evaluated_at` has the date-time format and records the time at which every control was evaluated, for example `"2025-03-12T18:22:41.123456Z"`. `organization_id` holds the organization's UUID, for example `"a1b2c3d4-e5f6-4789-a012-3456789abcde"`. Both sit beside the `controls` list rather than inside individual controls.